Forty branch restaurants each submit a weekly inventory, and a developer intends to give every branch its own long-lived helper agent, with each helper passing supplier questions to further helpers.

Subagents in Claude Managed Agents (beta, header `managed-agents-2026-04-01`) have two limits that rule this out. Delegation goes only one level deep, so a subagent can't delegate onward. A session can also have no more than 25 child threads at a time, and idle threads count. Advisor threads and the threads of a workflow run are left out of that count.

Subagents are the right choice when the agent should follow up after a report, or when it needs listed specialists with their own system prompts and tools, such as a produce buyer and a beverage buyer. The forty-branch sweep fits a dynamic workflow, a program that runs many agents in the background (type `multiagent_20261001`, unavailable on Amazon Bedrock).